**Our proxy doesn't decrypt traffic. Do I still need custom MCP tunnel images?**

*I thought every Claude Enterprise MCP tunnel behind an outbound proxy needed rebuilt images with the proxy's root certificate in them. Ours just passes HTTPS along without opening it.*

No, building images belongs to the TLS interception case. When your network's HTTP forward proxy doesn't intercept TLS, the work comes down to three steps:

1. Set the forward proxy's address, which the tunnel stack's setup component and tunnel client read from the `HTTPS_PROXY` environment variable.
2. Configure the forward proxy.
3. Continue the deployment.

The choice of which tunnel tokens the proxy may read arises only with a forward proxy that intercepts TLS.